A museum volunteer named Hal spends evenings copying exhibit titles out of an old cataloguing program by hand. He has a Pro plan, and he has just switched on the setting that lets Claude work in his desktop apps. Nothing has happened yet, and he wonders what comes next.

That setting enables computer use, a beta feature for Pro, Max, and Ultra plans in which Claude clicks and types on the screen. To put it to work, Hal opens Cowork or Claude Code in the Claude Desktop app and starts a session. He then makes a request involving the app, such as, "Open the cataloguing program and list the exhibit titles." Claude asks for permission to access that app before it proceeds, and Hal must approve the prompt. His computer has to stay awake with Claude Desktop open.